Automatic publishing of entries is forbidden in Anthropic's Claude Code playground, whether the mechanism would be a workflow, a hook, a script or a scheduled task. None of these may be added for that purpose. The permitted route is a pull request, which merges after a maintainer has reviewed it. Both the route and the prohibition are laid down in `CLAUDE.md`, the instruction file of the GitHub repository anthropics/claude-code-playground.